**How to start a Claude project on a Team or Enterprise plan**

These steps apply to the redesigned Claude projects, which Anthropic announced in beta for Team and Enterprise plans on November 30, 2026.

1. **Wait for an Owner to enable projects.** As the Project coordinator setting rolls out, Owners can turn projects on in Organization settings > Projects.
2. **Create the project.** Open Projects in the sidebar on the web or in the Claude desktop or mobile app, then select New project.
3. **Describe the work in the coordinator.** The coordinator is the project's main chat. Claude helps manage the work from there by creating threads, each handling a part of the job.
4. **Follow or steer.** Track progress in the coordinator, or open a thread to direct its details. Projects work on the web and in the desktop and mobile apps, so any thread can be steered from a computer or a phone.
5. **Find it again.** A new project opens from both the Chat tab and the Code tab. It isn't shared with other members.

Two of Anthropic's examples show what a first request might be. A member can ask Claude to prepare for a launch, and Claude builds the launch page, writes the support FAQ and drafts the announcement email in separate threads. Or a member can upload a support ticket export and ask for the 10 most common integration mistakes. Claude writes them up in the project, where later threads can build on them.